Waiting for a reply and handling a possible failure are both visible in the line that sends a Messages request to Claude from Rust. In the Anthropic Rust SDK, `.await` covers the waiting and `?` covers the error case. The surrounding function in the quickstart is therefore async and returns a result: it carries the `#[tokio::main]` attribute, finishes with `Ok(())`, and has the return type `anthropic::Result<()>`.

```rust
#[tokio::main]
async fn main() -> anthropic::Result<()> {
    // client and params are built here
    let message = client.messages().create(params).await?;
    println!("{}", message.text());
    Ok(())
}
```